**Scopes in Claude Tag**

A scope in Claude Tag, the Claude app for Slack, is a channel, a workspace, or the whole organization. Every scope has its own page under **Claude's access > Channels**, and the **Slack** page there holds the settings for the whole organization. If the **General** tab of the **Slack** page shows a **Respond in channels** switch rather than **Respond in all channels**, the organization has a single on-or-off switch in place of the per-scope switches and version settings.